**What does the user actually see on the approval prompt for an MCP App tool?**

For an app tool, one that your view registers for Claude to call, the prompt names the connector and the tool's `title`. Leave `title` unset and the user sees the `name` in its place, for example `add_item` where **Add item** could have appeared.

The user can also read the values Claude is sending, your `description`, and the tool's inputs, so write them with a human reader in mind. In TypeScript, these fields go in the second argument of `app.registerTool` (`@modelcontextprotocol/ext-apps` 1.7.0 or later), here with zod 4.2 or later:

```ts
{
  title: "Add item",
  description: "Add an item to the shopping list that is open in this view.",
  inputSchema: z.object({ name: z.string().describe("The item to add") })
}
```